**Am I right that Code Review no longer hunts for type errors? Also, can admins see what each pull request cost?**

You're right. Claude Code 2.1.353 changed Code Review to stop looking for errors that your compiler or type checker would catch. Its comments now focus on bugs that show up when the code runs.

Per-pull-request cost is available too. The cost CSV in Code Review admin settings gained a "Pull request" choice in the same release. Selecting it gives you one row for each pull request reviewed in the dates you choose, and every row lists that pull request's review count and cost.